Claude Fable 5.2 uses adaptive thinking when a Messages API request has no `thinking` key. Omitting the key means the request runs with this configuration:

```json
{"type": "adaptive"}
```

Consequently, when a captured Claude Fable 5.2 request without a thinking configuration is given that value for a preserved-thinking test replay, it keeps the thinking type it already had.